# Worked example: two managed sources on one Linux machine

A Linux workstation runs a Claude Code version later than v2.1.273. It receives server-managed settings from claude.ai and also has `/etc/claude-code/managed-settings.json`. Both are admin sources, and the remote one ranks higher and is selected. The file includes these keys:

```json
{
  "allowManagedMcpServersOnly": true,
  "sandbox": {
    "network": {
      "allowManagedDomainsOnly": true
    }
  }
}
```

**Network lock.** The file's `true` is enough to turn the lock on. Suppose each source lists a different domain in `sandbox.network.allowedDomains`. Claude Code unions the lists, together with `WebFetch(domain:...)` allow rules, so both domains are on the allowlist. `sandbox.filesystem.allowManagedReadPathsOnly` would treat `sandbox.filesystem.allowRead` the same way.

**MCP lock.** This lock is also on, but its list is chosen by rank and not unioned. If both sources set `allowedMcpServers`, the remote list is the managed one. If only the file does, the file's list is used. If neither a managed source nor parent settings from a host application supply a list, no server is blocked. This needs v2.1.273 or later.

**Environment variables.** Say the remote `env` defines variable A, and the file defines A and B. A comes from remote settings and B from the file, because each variable is taken from the highest-priority source that defines it. This holds from v2.1.223, apart from a few variables with their own rules.

**Effort cap.** If the file's `maxEffortLevel` is lower than the remote one, the file's cap applies. A developer can lower it further in their own settings or with `--settings`, and no source can raise it (v2.1.267 or later).